**The Argo CD Application for a Claude Enterprise MCP tunnel**

The Argo CD Application holds the values for a Claude Enterprise MCP tunnel managed with Argo CD. Applying a change takes three steps: edit the values in the Application, start a manual sync, and watch the rollout. When the change is a new release, set the chart only after the checks of the upgrade procedure pass. With the default name `mcp-tunnel`, the third step runs:

```bash
kubectl -n mcp-tunnel rollout status deployment/mcp-tunnel
kubectl -n mcp-tunnel get pods -l app.kubernetes.io/component=gateway
```